A developer monitoring a podcast hosting dashboard wants Claude to see network activity, so he adds one setting and gets a configuration error:

```python
browser = MyBrowser(backend, configs={"read_network": {"enabled": True}})
```

His `MyBrowser` is a driver for the beta browser toolset in Anthropic's Python SDK, a subclass of `BetaAbstractBrowserToolset20260801`, and it never implemented `read_network`. Turning on a member (one of the toolset's browser actions) that the class doesn't implement is a configuration error, in TypeScript as well as Python.

The fix is to implement `read_network` in the driver, returning a string, and then enable it. There is one exception to the rule: a class that overrides `execute` gets no such error, because the SDK then counts every member as implemented. That override doesn't teach the browser anything, so members the driver can't serve must be turned off with `configs`.